A consultant is preparing a workshop on trimming Claude costs for small software shops. Her slide on controlling how many tokens Claude spends per reply needs a footer saying who can use the technique and under what terms, and her draft reads "works everywhere."

The technique is Claude Platform's effort parameter, and the footer needs more care. Effort is available on select models only, such as Claude Opus 5.6, Claude Sonnet 5.5 and Claude Haiku 5.5, and the model list is given per platform. The feature is eligible for HIPAA readiness. It is also eligible for zero data retention, with restrictions that apply to Covered Models.

An accurate footer would read: "Select models. Eligible for HIPAA readiness and for zero data retention, with restrictions on Covered Models. Set `output_config.effort` in the Messages API, or `effort` in Managed Agents."